**An AI use policy for Claude: short first, then revised**

An AI use policy is the written document that gives nonprofit staff guardrails for using their organization's Claude account on the Team or Enterprise plan. It should begin short and be treated as a living document. Having no written AI policy yet is normal, and the drafting doesn't start from scratch. The organization's existing confidentiality rules still apply, and most of the policy's work is saying how those rules carry over to Claude.